A production planner sees a row that looks as if it should link to a known work order once its key is cleaned up, yet it is missing from the joined results. She wants to know what is holding it back.

The place to look in the claude-for-manufacturing plugin's consolidated dataset is `join_status`, a required enum on every entity tab. It takes five values: `matched`, `unmatched`, `normalized`, `duplicate` and `proposed_normalization`.

Her row carries the last one. A `proposed_normalization` row matches only once a proposed fix is approved, and such fixes concern mismatch classes 2 to 5 of the eight classes that `data-consolidate` uses for join failures. On a yes, the status becomes `normalized`. The contract stresses that the row is not joined until then, so it stays out of the join while the approval is pending.